`400` and `404` are the two status codes that the Claude Enterprise Plugins API returns to certain keys while the Compliance API is off. A `GET` request gets `400` when its key has `read:compliance_org_data` but neither `read:plugins` nor `read:org_audit`. The exception is a key with no organization of its own, which receives `404` on every request for as long as the Compliance API remains off.